# Self-Test: Five True-or-False Claims About the Claude Files API in TypeScript

The Files API stores uploads that Messages API requests reference by `file_id`. Each claim below is followed by its verdict.

**1. "A 620 MB PDF uploads fine as long as the organization has space left."**
False. Two separate limits apply: a single file can be at most 500 MB, and an organization's total storage is 1 TB. This file breaks the first limit regardless of the second.

**2. "Calls to `client.files` must send `files-api-2025-04-14`."**
False. That was the beta header, and the Files API has left beta. With TypeScript SDK 0.119.0 or later, `client.files` is used with no beta header.

**3. "`expires_in_seconds: 1800` makes a file last thirty minutes."**
False. This upload parameter accepts whole seconds from 3,600 (1 hour) to 7,776,000 (90 days), measured from the upload, so 1,800 is below the range. The chosen value is fixed once the upload is made.

**4. "Setting an expiry proves that the file's data will be deleted at that moment."**
False. Expiry is not a guaranteed-deletion control. The File expiration topic in Claude Platform's Files documentation should be read before expiry is relied on for data handling.

**5. "A block that references an uploaded PDF can be titled and can enable citations."**
True. With `uploaded` as the result of `client.files.upload`, both fields sit on the `document` content block beside `source`:

```typescript
{
  type: "document",
  source: { type: "file", file_id: uploaded.id },
  title: "Q4 Report",
  citations: { enabled: true },
}
```